**Q: Our OpenTelemetry dashboard shows `claude_code.session.count` dropping, but nobody reports using Cowork cloud sessions less. Are we losing data?**

A change in Claude Code 2.1.326 (November 16, 2026) may explain it. That release changed Cowork cloud sessions to hold an organization's OpenTelemetry export until the first turn. A session that gets no message sends nothing at all, and the release note said that `claude_code.session.count` can fall for this reason. A lower count can therefore reflect sessions that were started but never received a message, rather than less real use. Check whether the drop lines up with that release, and allow for the change when comparing numbers from before and after it.